**My Claude Managed Agents session went idle, the agent had written a report to `/mnt/session/outputs/`, and my file listing didn't include it. Did I lose the output?**

You may simply have listed too early. In Claude Managed Agents (beta), files written to `/mnt/session/outputs/` show up in the session-scoped Files API list shortly after the agent finishes writing them. Sometimes that happens a few seconds after the session goes idle, so idle status doesn't guarantee that every output is listed yet.

Wait briefly and list again. Appearance in the list is the signal to rely on: once the file is there, its upload is complete. For automated pipelines, retry the listing after a short delay whenever an expected output file is absent.